Renée, an IT administrator at an engineering consultancy, is staring at a change record in which the before and after values are identical. She assumes the record is a glitch and is about to filter such entries out of her report.

She should keep it. The record is a `platform_google_managed_project_data_controls_updated` activity from the Claude Compliance API feed, `GET /v1/compliance/activities`, and its update entry looks like this:

```json
{
  "type": "storage_bucket",
  "region": "us",
  "previous_value": "123456789012",
  "current_value": "123456789012"
}
```

Type `"storage_bucket"` means that the Cloud Storage bucket configured for the region changed. The two values are not bucket names. They are the numbers of the Google Cloud projects that hold the old and new buckets, so they are equal when both buckets are in one project. Different numbers would mean that the new bucket sits in another project.